**What the srt profile-grant refresh needs in order to finish**

Before a Windows (alpha) session starts, Anthropic Sandbox Runtime may re-run the grant that makes profile tool directories readable. Missing or relocated objects do not hinder it: a recorded object that has vanished is dropped, and a moved one loses its entry at its new location. An unfinished run is different, since a failure, a timeout or a competing session makes `initialize()` reject with a typed error. The refresh requires that no other sandbox session or command be running, and when one is, the error is `profile_grant_blocked_by_session`.